A runbook is being written at a grant-proposal drafting company for one awkward case: a university flagged as eligible before the company had accepted the newer terms, whose `storage` feature now sits at `inactive`.

On Claude Platform, a customer marked under only the zero data retention (ZDR) terms moves to Enterprise Frontier Safeguards (EFS) in six steps, in this order:

1. Finish setting up the organization, including the EFS terms.
2. Have the Anthropic account team confirm that this customer can be marked for EFS.
3. Move the customer's ZDR requests to 30-day retention, or pause them.
4. Remove the mark.
5. Mark the customer again.
6. Check the customer's status.

The runbook needs a hard stop after step 2 until the answer arrives, because the following steps end the customer's ZDR. Requests move to a workspace with EFS on only after Anthropic approves the user profile.